A repeat report of an already-tracked problem can still carry value: it may hold new details, which should be added to the existing ticket, or add urgency, such as more affected customers, in which case priority should go up. The new ticket also gets linked to the original, and the customer is told that the problem is a known issue being tracked. That handling of duplicates is prescribed by the ticket-triage skill in Anthropic's customer-support plugin.